The `comments` skill in Anthropic's regulatory-legal plugin (claude-for-legal repository) states its purpose in terms of one risk. NPRMs, or notices of proposed rulemaking, have deadlines, and the skill treats the choice to file a comment or not as an attorney's call. In its words, "the deadline disappearing without a logged decision is the risk." For that reason it does two things: it surfaces open comment periods and it records the decisions made on them.